Carlos administers the Claude Enterprise organization of one department in a construction group. A sister department uses a plugin that he is curious about, so he puts its organization ID into his lookup request with his own `read:plugins` Admin API key. The answer is a 404.

That result is expected from the Get Plugin endpoint of the Claude Plugins API, `GET /v1/organizations/plugins/{plugin_id}`. Its `organization_id` query parameter can point at a different organization only when the key has the `read:org_audit` or `read:compliance_org_data` scope and was created for all of a parent organization's linked organizations. Any other key may pass only its own organization's ID, and naming another organization returns a 404.

Carlos can keep passing his own organization's ID. For the sister department's plugin, he asks central IT, whose `read:org_audit` key covers all of the parent's linked organizations.